**Question, chatty:** I keep getting lost in the Python SDK's namespaces. All I want is to let Claude read our Cloud Storage through a Claude Tag Bundle, without write access. What's the call?

**Answer:** The method is `client.beta.organization.claude_tag.bundles.credentials.create`. Its first argument is the Bundle ID, followed by keyword arguments:

```python
from pathlib import Path
import anthropic

client = anthropic.Anthropic()

credential = client.beta.organization.claude_tag.bundles.credentials.create(
    "capp_011CZkZjLP1cWxj5EtMmdgbq",
    display_name="Cloud Storage reports",
    allowed_hosts=["storage.googleapis.com"],
    auth={
        "type": "gcp_service_account_key",
        "key": Path("service-account-key.json").read_text(),
        "scope": "https://www.googleapis.com/auth/devstorage.read_only",
    },
)

print(credential.id)
```

Swap in your own Bundle ID. The `devstorage.read_only` scope requests read-only access, and `credential.id` holds the new credential's ID. The Claude Tag API is in beta, serves Claude Enterprise organizations only, and needs an Enterprise Admin API key.